For a recipe app whose C# backend asks Claude for ingredient substitutions, one engineer has started writing a loop that resends any call that fails from a brief hiccup. Before finishing it, she wants to know whether the library already covers this.

It does. With default settings, the Anthropic C# SDK retries certain errors up to two times, so a request gets three attempts in all. The errors it retries are:

* Connection errors and timeouts
* 408 Request Timeout
* 409 Conflict
* 429 Too Many Requests
* 5xx server errors

No setup is needed. A plain client talking to the Claude API already behaves this way:

```csharp
using Anthropic;

AnthropicClient client = new();
```

A dropped connection or a 429 on her substitution call is therefore resent by the SDK itself, and she can delete the loop for those cases.